"Narrow before broad" is the ordering rule for error branches in the Claude API SDKs. A branch for one error code is narrower than a branch for an HTTP status, and both are narrower than a branch for every error response, which is `anthropic.APIStatusError` in Python. When a new error code gets its own branch, that branch is inserted ahead of all broader ones. Placed after them, it loses the error to the broader branch.